A travel agency's developer has Claude produce a complete week-long itinerary from a single prompt. By the time he sees any text, the destinations, daily schedule and descriptions are woven together, and he has had no chance to check the destinations against the tours that the agency actually sells.

A chaining workflow creates that checkpoint. It splits a large task into smaller requests that run in sequence, and it is a good choice when a developer wants to process or validate Claude's outputs between steps, or needs to maintain focus on specific aspects of a larger task.

He can first ask Claude only for destinations, then validate that list with his own code against the tour catalog. A second request builds the schedule from the approved destinations, and a third concentrates on the descriptions.